A team that doesn't want to shepherd every GitHub pull request manually through review, fixes, and an approval decision can hand those steps to three agents. Finding issues falls to Code Review, pushing fixes to PR Steward (public beta), and applying a written approval policy to Claude Approvals (public beta). Anthropic groups the three under the name Claude Ship and offers them to organizations on Team and Enterprise plans. What actually merges still depends on the organization's own settings and on the branch rules configured in GitHub.